`/wasted-spend` is a slash command in the Windsor.ai for Search Ads plugin for Claude. It looks at ad groups on Google Ads, Microsoft Ads and Yahoo! JAPAN Ads and finds two kinds: those that spend without converting, and those that spend at more than twice the account's cost per conversion. The ad groups it finds are fixed after the user approves.